**Decision guide: which Claude for Nonprofits fundraising skill fits the task?**

The Claude for Nonprofits plugin, used in Claude Cowork, does more than find funders and draft grant reports. Its fundraising skills also check your fit for a grant, write letters of inquiry and proposals, prepare for and follow up on funder calls, thank donors, and draft a year-end appeal. Each one starts the same way: describe the task and share your documents.

**You aren't sure that your organization qualifies for a grant.** Choose `/funder-and-grant-research` before you put time into the application. Give Claude the request for proposals and documents that describe your organization. Every requirement comes back rated "Met", "Not met", or "Can't tell yet". Wherever you see "Can't tell yet", supply what's missing and ask for another check.

**You need a letter of inquiry or a proposal.** Choose `/grant-proposal-writing`. Claude bases the draft on the funder's application guidelines, one or two past proposals, and your latest outcomes report. Claude can make mistakes, so confirm that every figure matches the source it cites.

**You owe donors thank-you letters.** Choose `/donor-and-funder-relations` and share this year's gift records. Each letter states the amount, date, and purpose of that donor's gift. Claude also lists the letters that need a closer look, and those are the ones to read first.

**Your year-end appeal is due.** The skill is again `/donor-and-funder-relations`. Share your gift records plus one story from your program that the person in it agreed to share. Read the finished appeal for any figure or story that didn't come from you, and cut it if Claude can't cite a source.